Aura Intelligence, which runs a platform for Organizational Decision Intelligence, shortened its job title classification work after adopting Claude in Amazon Bedrock. Title classification means sorting job titles into categories of roles across industries and languages. Anthropic's case study states that the task previously took Aura 2-3 months and became a 30-minute automated process.